An administrator at a logistics company keeps a hand-edited spreadsheet of the access roles that exist in the company's Claude organization, and it drifts out of date whenever a colleague adds or removes one. She wants the list to come straight from the system.

The Claude API endpoint List RBAC Roles does this job. A `GET` request to `/v1/organizations/rbac_roles` lists the RBAC Roles in the organization, so her spreadsheet can be regenerated from the response instead of typed by hand. One condition applies: the RBAC Roles API is available to Claude Enterprise organizations only, so the approach works for her only if the company's organization is a Claude Enterprise one.

```bash
curl https://api.anthropic.com/v1/organizations/rbac_roles \
    -H 'anthropic-version: 2026-10-21' \
    -H "Authorization: Bearer $ANTHROPIC_API_KEY"
```